Tom has been messaging developers one by one, asking them to set a longer stream timeout for Claude Code on their own machines. His Claude apps gateway already has three policies that deliver Claude Code settings, one each for the backend, mobile and research teams, and he wants all three teams covered.

Those gateway policies can carry the value. To deliver `CLAUDE_STREAM_IDLE_TIMEOUT_MS`, Tom adds an `env` entry to each policy in `gateway.yaml` that already delivers Claude Code settings to the developers he wants to cover. The entry goes under whichever key that policy already has: `code`, `cli`, or `settings`. Under that key, the entry looks like this:

```yaml
env:
  CLAUDE_STREAM_IDLE_TIMEOUT_MS: "1800000"
```

He then restarts the gateway, and developers restart Claude Code to get the value.